The metrics-review skill belongs to the Product Management plugin in Anthropic's GitHub repository anthropics/knowledge-work-plugins. Its job is to review and analyze product metrics, identify trends and surface actionable insights. A user invokes it as a slash command:

```
/metrics-review $ARGUMENTS
```

Here `$ARGUMENTS` stands for whatever the user supplies after the command, and the skill's argument hint describes that as `<time period or metric focus>`.